A genealogy service has its Claude Managed Agents (beta) agent transcribe parish registers in bulk. The developer wants the job to go wider and last longer, and hunts through the agent and session settings for a knob to turn.

No such knob exists. The job is a dynamic workflow run, which the agent starts for work with many pieces and which spreads that work across threads, each with its own context. The server sets the run's limits, and client code can't configure them:

- 64 threads working at once in one run today, a number the API doesn't promise
- 1,000 threads over a run's life, which is not a hard ceiling
- a 24-hour lifetime by default, which the agent can shorten
- 10 runs open at once per session by default, idle runs included

The developer plans batches around these numbers and handles the errors that report them.